**Job names that Claude Code rejects**

At a genomics lab, Hana's pipeline labels each run with a readable name such as `sample 14 alignment`. Her Model Context Protocol (MCP) server returns that label to Claude Code as the job's handle, and the calls fail with a tool error beginning `MCP server "<name>" returned a malformed task handle for tool "<tool>"`.

Under the MCP tasks extension, a server answers a long `tools/call` with a task object, and that object's required `taskId` has format rules. Claude Code accepts at most 1,024 printable ASCII characters with no spaces. Hana's spaces break the rule, while an ID such as `align-14-7f3a9c2e` passes.

Length depends on the version. Before Claude Code v2.1.332, the `taskId` limit was 128 characters. If some colleagues run older versions, she should keep her IDs within 128 characters so that they work for everyone.